**CwdChanged hook input in Claude Code**

`CwdChanged` is a Claude Code hook event that runs when a shell command in the main conversation changes the working directory, such as when Claude executes `cd`. Besides the common input fields that hooks share, its JSON input has two fields of its own: `old_cwd`, the directory before the move, and `new_cwd`, the directory after it.

```json
{
  "session_id": "abc123",
  "transcript_path": "/Users/.../.claude/projects/.../transcript.jsonl",
  "cwd": "/Users/my-project/src",
  "hook_event_name": "CwdChanged",
  "old_cwd": "/Users/my-project",
  "new_cwd": "/Users/my-project/src"
}
```